A podcast network's archive has an internal MCP (Model Context Protocol) server with a tool that returns a short sound clip. The server's logs show success, but the Claude agent calling the tool receives an error each time.

The cause is the content type. In Claude Managed Agents (beta), a self-hosted sandbox worker wraps MCP tools as custom tools and posts each server response back as a `user.custom_tool_result`. Some MCP content has no equivalent in a tool result, with audio blocks and resource links as two examples. Such content surfaces as an error, just as a tool error reported by the server does.

A developer seeing this symptom should check what the tool returns. A clip tool that sends an audio block, or an episode lookup that sends a resource link, will produce the error, so these return types are worth reviewing before the tools are declared on the agent.